**Do I need an admin to export the ID for a project in claude.ai's new projects experience?**

No export is needed, and no admin. Any person who can open the project can copy its ID from the claude.ai URL: take the text that follows `/project/` and stop before a question mark, if there is one. The result starts with `chan_`. This applies to the new projects experience, where a project is a single ongoing conversation in which Claude coordinates related work. Pass that `chan_` ID to the project tag endpoints of the Claude Enterprise Admin API (beta). The shortcut doesn't carry over to classic projects, whose `claude_proj_` ID isn't the one in their URL.